**Q: Usage drops after buying an Archera Guaranteed Commitment. Am I stuck paying for all of it?**

Archera says you are covered. A Guaranteed Commitment is a standard cloud commitment that Archera stands behind, with a term as short as 30 days. In its listing in the Claude marketplace, Archera states that if your usage changes, one of two things happens: Archera rebates what you don't use, or it releases you from the commitment entirely. This promise is made about Guaranteed Commitments specifically. Rebates are also among the figures you can explore through the Archera connector for Claude, next to daily savings, costs and premiums.